**Q: Once Claude has come up with search keywords in the Pinecone Cookbook example, how do I turn its reply into a Python list I can loop over?**

Parse it as JSON. The Claude Cookbook recipe "Retrieval-augmented generation using Pinecone" (February 18, 2024, Python, written for the older claude-2.1 model) has Claude return the keywords in a JSON object so that they can be parsed easily from its output. The prompt asks for one property, "keywords", containing a list of strings. With the JSON text in `keyword_json`, `json.loads` converts it and `data["keywords"]` gives the list.

```python
import json

keyword_json = "{" + get_completion(create_keyword_prompt(USER_QUESTION))
data = json.loads(keyword_json)
keywords_list = data["keywords"]
```

The helper `get_completion` sends the prompt from `create_keyword_prompt` to claude-2.1. The `"{"` is prepended because that prompt already ends with the object's opening brace.